A quoting chain that prices from memory of its member skills drops the rules that make a price defensible, so one Claude for Manufacturing skill from Anthropic has Claude read each member's instructions first. Routings, actuals and the backflush check at step 6 call for the `data-consolidate` SKILL.md. Steps 9 through 11 call for the one belonging to `quote-build`. The opening five steps, and step 2 again once a customer's answers arrive, call for `customer-inquiry-intake`. These loading instructions come from `rfq-to-quote`.